**Q: How are figures marked up in the `k12-check-for-understanding` student file?**

In the student template of Anthropic's `k12-check-for-understanding` skill, a figure is an inline `<svg>` with `role="img"` and an `aria-labelledby` attribute that points to two text elements inside it:

```html
<svg viewBox="0 0 420 110" role="img" aria-labelledby="i1-t i1-d"
     xmlns="http://www.w3.org/2000/svg">
  <title id="i1-t">[what the figure shows, in the terms the item is read in]</title>
  <desc id="i1-d">[enough detail to work the item from this text alone]</desc>
</svg>
```

The value `i1-t i1-d` matches the two ids. The `<title>` says what the figure shows, using the terms in which the item is read. The `<desc>` gives enough detail for a student to work the item from that text alone. This wiring makes a screen reader announce both elements.